An agent that triages issues on a schedule has no one at the keyboard, and the same is true of a backfill or an evaluation run. For this unattended work on Claude Platform, the biggest saving that leaves quality intact is prompt caching. Next in size comes sending the jobs through the Batch API, where tokens, cached ones included, cost half as much and results come back within 24 hours. Claude Managed Agents sessions cannot use it.